For language tooling, `allow_package_managers` set to `true` adds these registries, among others, to a Claude Managed Agents (beta) cloud sandbox with `limited` networking:

- Python: `pypi.org`, `files.pythonhosted.org`
- Node.js: `registry.npmjs.org`, `registry.yarnpkg.com`, `nodejs.org`
- Rust: `crates.io`, `index.crates.io`, `static.crates.io`, `static.rust-lang.org`
- Ruby: `rubygems.org`, `index.rubygems.org`
- PHP: `packagist.org`, `repo.packagist.org`
- Go: `proxy.golang.org`, `sum.golang.org`, limited to some `GET` and `HEAD` requests

Anthropic can change the list. A successful prompt injection from untrusted input could copy files out through an allowed host.